Dmitri builds front-end dashboards. His newest screen lists items from Claude chats with a name and a label for the kind of item, and he asks whether both values will always be there to display.

They may not be. In the Claude Compliance API, the metadata of an artifact version arrives as an `ArtifactRetrieveResponse` object, and the two fields that Dmitri needs are declared this way:

```
artifact_type: string or null
title: string or null
```

The field `artifact_type` holds a MIME-like artifact type, that is, a label written in the style of a media type, for example `application/vnd.ant.code`. The field `title` holds the artifact title. Since either one can be null, Dmitri's list has to handle a row with no title, no type or neither, for instance by showing placeholder text of his own.